**Wrong credential type as a Scribe failure**

One common reason a Zoom AI Services Scribe pipeline fails is the use of the wrong type of credential. The Zoom plugin for Claude records this in its Scribe Transcription Pipeline use case, where the mix-up is between a normal OAuth token and a Build JWT. Its minimal flow shows which one is expected: before any Scribe request is submitted, the flow generates a Build JWT.